A newly appointed Owner at an architecture firm, Tunde, was told that Claude Enterprise has a "security center" where he can compare the firm's settings with Anthropic's recommendations. He is looking for an entry with those words and isn't sure which one to pick.

The entry he needs is labeled "Security posture." The route has two steps:

1. In Claude, open the account menu and choose "Organization settings."
2. Select "Security posture."

That opens the security center, the Claude Enterprise page that checks settings for chats, Claude Cowork and Claude Code against the configuration Anthropic recommends. As an Owner, Tunde can open it, and so can the Primary Owner. Other colleagues need a custom role that includes Security posture access, which some organizations, HIPAA-ready ones among them, can't grant through custom roles.